**Why MCP tasks were made a first-class concept**

MCP was looking to move away from stateful protocol interactions, and tasks (pollable handles for asynchronous work) were still experimental. Those conditions made a more radical change seem worthwhile, one that would reduce the complexity of the whole specification and make tasks more native to the protocol. The aim was for tasks to serve all persistent operations and stop being a parallel, specialized feature. The design choice that did this was permitting unsolicited tasks alongside immediate results, made in SEP-2663, the Tasks Extension proposal created 2026-04-27. Its Final text excludes later protocol changes.